Renewal is close, and a customer success manager wants to know whether her main contact has done anything lately or has gone quiet.

She can find out from the Recent Activity part of the profile that Claude produces with the contact-research skill in the Common Room plugin (anthropics/knowledge-work-plugins). It covers the last 60 days, and the template spells out the format:

```
**Recent Activity** (last 60 days) [If activity returned]
[3–5 bullets with dates; lead with this, and flag it when the newest is over 30 days old]
```

The skill thus tells Claude to give three to five dated bullets and to lead with this activity. If her contact's latest action happened 40 days ago, it falls inside the window, and Claude is told to flag it because it is over 30 days old. The activities are the contact's own, not her team's.